**Updating a Claude Code artifact**

An artifact is a live, interactive web page that Claude Code publishes from a session to a URL on claude.ai, on Pro, Max, Ultra, Team, and Enterprise plans. An update reaches the page in one of two ways: you ask Claude to revise it, or a long-running task republishes it as the work progresses. Either way, Claude publishes again to the same URL. A revision request is an ordinary prompt:

```text
Add a per-region breakdown below the summary chart and republish.
```